# Troubleshooting the Claude apps gateway: boot failures, ignored edits and wrong client addresses

**Symptom: the gateway fails to boot after a secret was moved to `${VAR}`.**
In `gateway.yaml`, `${VAR}` resolves to the environment variable `VAR`, and an undefined variable stops the boot. Check that the name in the file matches a variable that exists in the gateway's environment. With container environment variables or AWS Secrets Manager through env injection, the two setups this form is meant for, confirm that the value reaches the container.

**Symptom: the configuration booted on a loopback address but fails on a shared host.**
Look for `listen.public_url`. The field can be left out only while `host` is loopback, and for any other address its absence fails the boot. The gateway needs the externally visible `https://` origin for the identity provider's `redirect_uri` and for discovery metadata, and it won't take that origin from `X-Forwarded-*` headers, which clients can spoof.

**Symptom: telemetry can't be enabled.**
Telemetry depends on `listen.public_url` too, so set the field.

**Symptom: an edit to `gateway.yaml` has no effect.**
The file is read once, when the gateway starts. Start the gateway again so that it loads the edited file:

```bash
claude gateway --config /path/to/gateway.yaml
```

**Symptom: IPv6 clients behind a proxy show up with the wrong address, or their address isn't picked up.**
Inspect the `X-Forwarded-For` entries that the proxy writes. Some proxies append a port to an IPv6 address without putting the address in brackets. The gateway may interpret such an entry as a different address, or it may not read the entry at all. Turn off the port option on the proxy.